**Knowing the organization and checking the schema in TRES matching**

Matching TRES ledger transactions to ERP invoices or bills depends on two kinds of background knowledge: which organization the session is connected to, and what the current schema looks like, since field names, enum values and argument shapes can drift. The TRES Finance plugin's `tres-invoice-bill-matching` skill covers both with TRES MCP tools rather than with queries or mutations. For the organization's identity it relies on `get_viewer`. For discovering the schema it relies on two tools, `introspect` and `build_query`.